What exactly does each extraction subagent get handed in the pre-meeting workflow?

In the `/pre-meeting` skill of Anthropic's Claude for Financial Advisors plugin, a `source-extract` dispatch carries the household identity, the one system to query, the tool names found for that system, the source's field schema, and the review window, or a plain statement that the source has no meaningful window. It returns a filled schema block. Tool names must be complete and written in full, never a guessed prefix or a shortened list, because a read calls only those of its system's tools that were named, by exactly those names. The skill also counts a question put to a system's own assistant as a read of that system, so it is no reason to leave the system unread.